**Q: In my Agent SDK app I leave project settings out through `settingSources`. Do the project's sandbox deny rules still protect those paths?**

They don't. When you exclude a settings source with the Agent SDK's `settingSources` option, or with Claude Code's `--setting-sources` flag, three things from that source stop applying to the sandbox: its `filesystem` entries (the `sandbox.filesystem` path lists), its `Edit` permission rules, and its `Read` deny rules.

So a `denyRead` entry or a `Read` deny rule that exists only in the excluded `.claude/settings.json` hides nothing from sandboxed commands in that session. Claude Code merges the lists from the settings files the session does load, so place any rule you depend on in one of those.